**We keep rebuilding the same things from scratch. What reusable pieces did Satispay build around Claude, and did any save measurable time?**

Anthropic's case study names three. Satispay's standard Java scaffolding for new services and tests started from an encoded pattern instead of a blank file. Modernization approaches were packaged into subagents so that the next team inherited the work. The most concrete case was data transformation: AWS Lambda functions that engineers once wrote by hand were generated from a specification by an internal subagent connected to an MCP server. Build time fell from three to five days to under an hour. CTO Fabio Rapposelli said, "Lambdas would routinely take over three days to build," adding, "Now it takes less than an hour."